# Where the two backup key files belong

An engineer at a freight-tracking company has generated encryption keys for backing up self-hosted Claude Managed Agents before an upgrade. He now has two files, and his instinct is to drop both into the same folder as the database dumps so that nothing gets lost.

The two files, created with the `age` encryption tool, need different handling. The private key, `cma-backup.agekey`, must be stored apart from the backups. It also has to be kept safely, because a restore can't be done without it.

The public key, `cma-backup.agepub`, stays in the current directory, the one where he runs the backup. On both Kubernetes and Docker Compose, the backup command reads it by a relative path in this final stage of the pipeline:

```bash
age -r "$(cat cma-backup.agepub)" -o cma_server-<old-version>.dump.age
```

Here `<old-version>` stands for the number of the release he is upgrading from.